**Moving a Console-built agent into files**

Hand-writing a file that mirrors an agent from the Claude Console produces a duplicate, because `ant apply` (`ant` CLI 1.30.0 or later) has no lockfile entry for the original and can't adopt it. The same holds for agents made with `ant beta:agents create`. For a Console agent, you need a `claude-lock.json` that already records its resources so that applying updates them. The download from **Export as code** in the Console comes with that lockfile.